**Troubleshooting "@" Document Mentions Backed by MCP Resources**

This entry applies to the Claude Academy example application, in which a Python client reads documents from a Model Context Protocol (MCP) server. The documents are exposed as resources, which are pieces of server data that can go directly into a prompt for Claude.

**Expected behavior.** Typing "@" followed by a resource name shows an autocomplete list of available resources. Selecting one includes its contents directly in the prompt. This is also the way to verify that resource reading works.

**Symptom: no autocomplete list appears.** To suggest a name such as "@report.pdf", the application code needs a list of document names. The MCP client obtains that list by reading the resource `docs://documents` from the server and returning the names to the code. Check that read first.

**Symptom: the document content is handled in the wrong format.** Resources can return different content types, so the client has to check `resource.mimeType`, the resource's MIME type, before deciding what to do with the text. A JSON resource needs parsing. A plain text resource can be returned as it is.

**Checking what the server returns.** The MCP Inspector has a Resources tab for reading a server's resources. In the example, reading `docs://documents/report.pdf` there returns the mimeType "text/plain" along with the report text. The ".pdf" in the name does not change that result, so the client should rely on the MIME type and return this resource's text without JSON parsing.